# Choosing `"omit"` or `"include"` for a Claude connector's file target

An MCP server that uses the experimental `io.modelcontextprotocol/files` extension gives Claude a target, an object saying where one file is sent or fetched. The target's `credentials` field is `"omit"` or `"include"`. With `"include"`, Claude transfers the file using the `Authorization` header that it sent on the tool call. These questions decide which value fits.

**Does the URL have the same scheme, host, and port as the connector's address?** If it doesn't, `"include"` isn't available.

**Does the MCP server's own application serve the URL?** A different application on the same host would receive the user's token, so don't name its URL in an `include` target.

**Does Claude call the server without an `Authorization` header, or does the listing say that the connector handles personal health data?** Choose `"omit"`. Claude refuses `include` targets in both cases, and for some other connectors too.

**Is it a large upload?** The bytes can reach the server 20 minutes after the tool call, carrying that call's token. If the server can refuse the token by then, choose `"omit"`.

**Is it a large download?** Choose `"omit"`. Under `"include"`, Claude fetches the whole file in a single `GET` and doesn't resume it.

**Does the response hold several upload targets?** Choose `"omit"`. Under `"include"`, Claude must start every upload within five minutes of the response, and it can send the files one after another.

A target that passes these questions can use `"include"`, and the server then has one more duty: it checks that the token on the transfer belongs to the user that it issued the target to.